**My understanding is that any difference at all in the tools I send invalidates Claude's earlier thinking. Correct?**

Not quite, because there are two exceptions. The preserved-thinking prefix check, which the Claude API applies to replayed `thinking` blocks on models such as Claude Fable 5.1, compares tools by name, description and `input_schema`. It accepts the same tools listed in a different order. It also leaves out a tool marked `defer_loading: true` that nothing has referenced yet.

The second exception is temporary: the deferred tool stays outside the comparison only until something references it. Other tool changes do break the check. An edited description or schema is reported as `tool_schema_changed`, and an added or removed plain tool is reported as `tool_set_changed`.